Tomás manages product for an outdoor-gear seller and would like to try one customer question from his terminal, then see how proposed back-office edits get accepted or rejected, without writing a loop himself.

The Agent SDK path in Anthropic's commerce-agents repository does both. It uses the same prompt, skills and tools as the other paths, but the Claude Agent SDK runs the loop, and nothing runs after the turn.

```bash
python shopping-agent/runtime-agent-sdk/main.py --once "a two-person tent under $250"
python merchant-agent/runtime-agent-sdk/main.py
```

The first command sends a single prompt to the shopping agent through `--once`. The second opens the merchant agent's console. Every merchant write is a staged change, meaning it waits until a person approves it, and in this console Tomás approves each one by answering y/N.